**Stock screening prompts for Claude: bad and good**

A stock screening prompt asks Claude to find companies that meet certain conditions. Compare two versions:

- Bad: "Find me good value stocks"
- Good: "Find companies with P/E below 15, positive free cash flow, and revenue growth above 5%"

P/E is the price-to-earnings ratio. The specific criteria in the second version ensure that Claude identifies companies matching your investment philosophy and screening parameters. Such precision is particularly important when you build screens or identify investment candidates.